The `<example>` and `<examples>` tags mark sample material in a Claude prompt. Each individual example goes inside `<example>` tags, and multiple examples are grouped inside `<examples>` tags:

```xml
<examples>
  <example>First example text</example>
  <example>Second example text</example>
</examples>
```

This markup lets Claude distinguish the examples from the instructions around them. It is the recommended structure for few-shot prompting, meaning prompts that contain a few examples, with current Claude models, including Claude 4.6 and later models and Claude Haiku 4.5.